**Q: Is there a rule for naming a TypeScript MCP server, or can I pick anything?**

There is a rule if you follow the mcp-builder skill from the anthropics/skills repository. Its Node/TypeScript checklist, written for projects already on v1 of `@modelcontextprotocol/sdk`, requires the format `{service}-mcp-server`. The guide specifies lowercase with hyphens and offers `github-mcp-server`, `jira-mcp-server` and `stripe-mcp-server` as examples. The name should describe the service being integrated, stay general rather than tied to particular features, and carry no version numbers or dates. It is set when the server is created:

```typescript
import { McpServer } from "@modelcontextprotocol/sdk/server/mcp.js";

const server = new McpServer({
  name: "service-mcp-server",
  version: "1.0.0"
});
```